Response time was the brief for a drive-through ordering assistant built on Claude, and it has fallen as far as recent rounds can push it. The developer wonders whether to close the project, although cost per order has never been examined.

After the original goal plateaus, the `/claude-api hillclimb` loop offers a change of target before stopping. The candidate is whichever untried guardrail metric (one watched so it doesn't slip) or perf field has the most headroom, here cost. Another round runs with the analyzer pointed at that target, on the condition that what was already won, the speed, does not regress. The person who set the goal must be asked first, since they may consider the job finished. The loop ends when no metric has obvious room left, or it reports the best result so far and asks.